Priya leads a small team that is about to build its first application on the Claude Agent SDK. Half of her developers write TypeScript and the other half prefer Python, and she wants one tool that helps both at the start of a project and at the end, when the work needs checking.

Agent SDK Dev fits that need. Listed on the Claude plugin marketplace as the Claude Agent SDK Development Plugin, it is a development kit for building Claude Agent SDK applications in TypeScript and Python. It covers the whole lifecycle of Agent SDK development, from initial project scaffolding, meaning the starting structure of a new project, to verification against best practices. Her team can create a project with the `/new-sdk-app` command and, after development, ask Claude to "Verify my Agent SDK application" to have it checked.